Cancel a Dream (`POST /v1/dreams/{dream_id}/cancel`), the Claude API endpoint that stops an asynchronous memory-store job called a dream, accepts three optional headers: `anthropic-version` (a string), `anthropic-beta` (an array of beta names) and `anthropic-workspace-id` (a string). The Dreams API is in research preview. Its documented cancel examples send these values:

```
anthropic-version: 2026-10-21
anthropic-beta: dreaming-2026-04-21
```